**Q: My co-founder says we should make our agent system modular now, even though it's early. Is she right?**

She is, by the reasoning in Anthropic's article "Building AI agents for startups", published November 3, 2025. For startups taking on larger agent challenges, it recommends building with modularity from the start. The reason given is that your needs will evolve, and redesigning from scratch wastes the progress you have already made. A modular system lets the team swap components and add capabilities without rebuilding everything. Modularity is one of three capabilities the article lists for this stage, alongside visible agent decisions and keeping humans in the loop where it matters.